**Q: If I switch the Compliance API off, all event capture stops completely, right?**

Not quite. Sending `state` as `disabled` to the Claude API's beta Update Compliance Settings endpoint (`POST /v1/organizations/compliance_settings`) shuts off two things: the Compliance API and the capture of organization activity events.

Access Transparency events are the exception. They continue to be captured for as long as the Compliance API is disabled. Once you set `state` back to `enabled`, the Compliance API activity feed returns them.

```json
{
  "state": {
    "type": "disabled"
  }
}
```

Be aware too that this request can be refused with HTTP 400 and `error_code` `compliance_api_in_use` when the organization has a feature that requires the Compliance API.